A workspace ARN in `Resource` cannot grant access to `/v1/user_profiles` on Claude Platform on AWS. Like `ListWorkspaces`, the IAM actions behind these routes are scoped to the account and need `Resource: "*"`. On the collection route `/v1/user_profiles`, a `POST` requires `CreateUserProfile` and a `GET` requires `ListUserProfiles`. On `/v1/user_profiles/{id}`, `GET` requires `GetUserProfile`, `POST` requires `UpdateUserProfile`, and `DELETE` requires `DeleteUserProfile`. Sending `POST /v1/user_profiles/{id}/enrollment_url` requires `CreateUserProfileEnrollmentUrl`. Each name takes the service prefix in a policy, as in `aws-external-anthropic:ListUserProfiles`.